Different symptoms can lead a self-hosted Claude Managed Agents operator to the same workaround. On one server all turns fail because the model gateway rejects streamed calls. On another, just the long replies fail because the gateway buffers them. When the first gateway can't be made to accept streamed calls, or the second can't have buffering disabled, the remaining option is to turn off streaming through the `gateway` provider's `inference.gateway.streaming` setting, after raising read timeouts.